Rafael is the first lawyer at a growing startup. It has no written AI rules and no standard form for assessing new tools, and he isn't sure where to begin. When the cold-start-interview skill of the ai-governance-legal plugin (Anthropic's claude-for-legal repository) finishes writing his practice profile, it has Claude propose first tasks. One is triaging the use cases he mentioned, with a risk tier and impact assessment checklist for each. Another is reviewing a vendor AI agreement in the queue against his positions.

Two further offers depend on what is missing. With no impact assessment template, Claude offers to build one from scratch: "Fifteen minutes." With no policy, Claude offers to draft one and gives the reason: "You're running without a written AI policy — if something goes wrong, you'll be explaining your governance verbally." Rafael lacks both, so he hears all four.